Over a year, a platform team at a grocery-delivery company has piled everything into its coding agent's standing instructions. The document now runs to six pages and still describes a deployment script that was deleted in spring. Omar, who looks after it, figures extra detail cannot hurt.

It does have a cost. The document is CLAUDE.md, the context file used by Claude Code, and it should be kept under a page. Claude reads all of it at the start of a session, so anything stale takes up context for no benefit. The paragraphs about the deleted script are read every time and help with nothing. Omar should remove them and cut the file back to what a new joiner would need on day one: the build, test and lint commands, the conventions that matter, and the things Claude keeps getting wrong.